**Q: My understanding is that in the Zoom plugin's distributed meeting design the service generates idempotency keys itself, and each worker manages its own Zoom token. Correct?**

Neither part is right. The distributed meeting architecture in the partner-built Zoom plugin (anthropics/knowledge-work-plugins) requires a caller-provided idempotency key on every create request. That key lets the service recognize a repeated request, and the caller supplies it. On the incoming side, webhook events are deduped by a stable event key, so a repeated event can be spotted and skipped.

Tokens are centralized as well. Under the heading of token isolation, the architecture uses a central token broker with a distributed lock, and it names Redis or a Postgres advisory lock for that lock. The meeting creation code asks the broker for a token through `tokenBroker.getToken()`.